**`Referenced <path> (not read: could not be examined)` in Claude Code**

```text
Referenced <path> (not read: could not be examined)
```

This line replaces an `@`-mentioned file when Claude Code couldn't work out where the path leads, for example because its symlinks form a loop. Claude is then told to read the path with its file tools. That attempt can succeed when Claude Code only ran out of time while examining the path. If the symlinks don't resolve, the read is refused too, and the remedy is to fix the link on disk or `@`-mention the file by a path that resolves.